An IT administrator at a design agency gave the project managers' custom role "Always allow" on a Jira tool, yet a manager reports that the option to stop confirmations is missing from her menu.

On Claude Enterprise plans, a member whose role is "Custom" gets an effective ceiling for each connector tool: the stricter of the organization-wide tool policy and the highest grant across her roles. Here the policy under Organization settings > Connectors is "Always ask," so a role grant of "Always allow" still yields a ceiling of "Always ask." The reverse pairing, a policy of "Always allow" with a highest role grant of "Always ask," produces the same result.

Under that ceiling the manager's personal options shrink to Needs approval and Blocked. To restore Always allow, the administrator needs both the policy and at least one of her role grants at "Always allow."